**Can I inspect someone else's published MCP server, including a Python one?**

*I haven't written a server. I just want to look at a couple of existing ones, one from npm and one from PyPI.*

Yes. Take the command that would normally launch the server and pass it to the MCP Inspector as its arguments:

```bash
# npm package
npx -y @modelcontextprotocol/inspector npx @modelcontextprotocol/server-filesystem ~/Desktop

# PyPI package
npx @modelcontextprotocol/inspector uvx mcp-server-git --repository ~/code/mcp/servers.git
```

Before you do, read that server's own README. Commands and arguments differ from one Model Context Protocol server to the next, so these two lines won't carry over unchanged to other servers.